**Validate in the worker thread, or before launching it?**

*In my Python async tool loop for Claude, I submit everything to the pool and let workers complain about bad arguments. What does Anthropic's example do?*

It checks first. `start_tests` returns a failed result at once when `package` isn't a string, so no work is launched. With valid input, it records the package name, submits the job to a `ThreadPoolExecutor`, and returns a running result.

```python
executor = futures.ThreadPoolExecutor()

def start_tests(tool_use_id, tool_input):
    package = tool_input.get("package")
    if not isinstance(package, str):
        return {"type": "tool_result", "tool_use_id": tool_use_id,
                "content": "Missing input: package", "status": "failed"}
    packages[tool_use_id] = package
    running[tool_use_id] = executor.submit(run_tests, package)
    return {"type": "tool_result", "tool_use_id": tool_use_id,
            "content": f"Started the tests of {package}. They are still running.",
            "status": "running"}
```

Here `packages` and `running` are dicts of package names and futures.